`ToolTextEditor20250728` belongs to the non-beta `Tool*` family in the Claude API Java SDK, and so does `ToolBash20250124`. Both are imported from `com.anthropic.models.messages` for use with `client.messages()`. They are examples of the family and not its full list. For `client.beta().messages()` the naming pattern changes to `BetaTool*` and the package to `com.anthropic.models.beta.messages`.

```java
import com.anthropic.models.messages.ToolTextEditor20250728;
import com.anthropic.models.messages.ToolBash20250124;
```